When a streamed response from a Claude 4.6 or later model stops midway because of an error, the text already received can still be used. A developer keeps everything the Messages API delivered before the failure, builds a fresh request with a user message that quotes this partial output and asks the model to carry on, and then streams the remainder. These three steps are the capture-and-resume strategy. It doesn't apply to a stream with structured outputs or strict tools, whose partial output is discarded.